**One Amazon package, two clients**

A logistics team is adding Claude-written shipment summaries to a TypeScript dispatch system, and it reaches its models through Amazon Bedrock. The developer finds two similar class names in her editor's suggestions and cannot tell which one to construct.

Both come from the Anthropic TypeScript SDK's Bedrock package, installed with:

```bash
npm install @anthropic-ai/bedrock-sdk
```

The choice depends on which Bedrock endpoint the system talks to:

| Client | Use it with |
| --- | --- |
| `AnthropicBedrockMantle` | The `bedrock-mantle` endpoint |
| `AnthropicBedrock` | The `InvokeModel` API on the `bedrock-runtime` endpoint |

If the dispatch system sends requests to `bedrock-mantle`, she picks `AnthropicBedrockMantle`. If it calls `InvokeModel` through `bedrock-runtime`, the matching client is `AnthropicBedrock`. A single install provides both. Claude Platform on AWS is a different integration, with its own package, `@anthropic-ai/aws-sdk`.